When troubleshooting the Claude add-ins for Excel, PowerPoint, Word, and Outlook from your own OpenTelemetry collector, each question maps to an attribute that a diagnostic log record can carry beyond the resource attributes. To see which part of Claude for M365 logged the warning or error, read `component`. The status of a failed HTTP request, if any, is in `http_status`, and a code from Office or that request is in `error_code`. For the error's name, usually its class name, check `exception.type`. The add-in's error category is `error_type`, with a tool's failure class in `tool_error_type`.